Developers who need a Windows app built on the Zoom Video SDK to receive another participant's shared screen can find C++ examples for two methods, one using the Canvas API and one using the Raw Data Pipe. Both appear in a screen share subscription guide shipped inside the Zoom plugin. That plugin is partner-built, lives in the anthropics/knowledge-work-plugins repository on GitHub, and helps Claude plan, build and debug Zoom integrations.